Picture a laptop shell with no API key, no auth token, no profile named by flag or variable, no Workload Identity Federation variables, and no settings for Google Cloud, AWS, Microsoft Foundry or Amazon Bedrock. The Anthropic CLI (`ant`) still has one credential source left to try. Had any of those earlier items matched, it would have won instead. The last fallback is the active or default profile stored on disk.